Every Monday, Claude used to tidy a folder of invoices on Ben's computer. The bookkeeper copied his data into a new project, saw the Monday job described in a file there, and was puzzled that the file didn't seem to trigger anything. A one-off job he had set up wasn't mentioned at all.

Both observations fit how "Copy to project" (Pro, Max, and Ultra plans) handles scheduled tasks from Dispatch, the retired limited beta feature in Claude Cowork. The file lists what each task does, when it runs, and which folders it uses. One-time tasks aren't listed. The file is only a list, so it doesn't run the tasks.

Ben can use it as a reference for setting up the Monday job again. He should check his scheduled tasks first, since tasks that already moved to the cloud keep running.